Cost-conscious founders of a grocery-list app use `claude-haiku-5-5` for quick replies and `claude-opus-5-6` for weekly meal plans. Before writing code for declined Claude API requests, they want to know whether the same fixes are meant for both models.

Claude's refusals and fallback troubleshooting, which deals with declined requests and retries on another model, lists twelve supported models:

- Fable: `claude-fable-5-2`, `claude-fable-5-1`, `claude-fable-5`
- Mythos: `claude-mythos-5-2`, `claude-mythos-5-1`, `claude-mythos-5`
- Opus: `claude-opus-5-6`, `claude-opus-5-5`, `claude-opus-5`
- Sonnet: `claude-sonnet-5-6`, `claude-sonnet-5-5`
- Haiku: `claude-haiku-5-5`

Both of the app's models appear, so the founders can apply the guidance to each, starting with a check of `stop_reason` for `refusal`. This list shows where the troubleshooting applies. Which models can take over a refused request is covered separately, in the fallback models reference.